**Q: I already use Claude Code every day. Can I just do the Agent SDK workshop exercises in Claude Code and skip the SDK?**

No. The exercises in Anthropic's Agent SDK workshop (the anthropics/agent-sdk-workshop repository) are written specifically around the Python API of the Claude Agent SDK, so Claude Code can't stand in for it there. You practise the SDK's own constructs in Python: configuring the main agent with `ClaudeAgentOptions`, sending it prompts through `client.query()`, defining tools with the `@tool` decorator, and describing sub-agents with `AgentDefinition`. Plan on working through the exercises with the Python SDK. The concepts still overlap, since Claude Code and the Agent SDK rest on the same primitives of tools, sub-agents and hooks.